**Which Claude API version does my Java client use, and how do I get `2026-10-21`?**

*We're on a 2.x release of the Anthropic Java SDK. Will taking the latest minor update move us to the newest API version?*

A minor update won't do it. Every request to the Claude API uses an API version, and in the Anthropic Java SDK that version is tied to the SDK's major version: your requests use whichever API version was current when that major version was released. Moving to a newer API version therefore means upgrading to a new major version of the SDK.

For `2026-10-21`, the first Java SDK release that uses it is 3.0.0, so a 2.x project has to make the major upgrade. Anthropic's guide "Migrating to API version 2026-10-21" explains the steps.